**I'm parsing `design_project_statement_accepted` events and `design_project_id` is often missing. I assumed every Claude Design event had one. How do I find what was moved?**

That assumption fails for this type. This Compliance API activity (`GET /v1/compliance/activities`) records a member at a HIPAA organization choosing to move Claude Design projects to claude.ai artifacts after seeing a statement, and `design_project_id` appears only where the member moved one project.

Check `design_systems_migration_id` as well, a value such as "dsmg_01HX...". It names the migration that the member started or joined, using the identifier from that migration's `design_systems_migration_started` activity, and it is absent otherwise. Your lookup should tolerate a miss, because a migration that never began has no `design_systems_migration_started` activity to match.